**My profile file is `configs/nightly.json`. What value goes in `ANTHROPIC_PROFILE`?** I'm wiring a pipeline job to run the Anthropic Terraform provider against the Claude API through Workload Identity Federation, and I can't tell whether it wants a path.

It wants the name, which here is `nightly`. The federation profile is saved as `configs/<name>.json` in the configuration directory, and `ANTHROPIC_PROFILE` holds that `<name>`. The job also has to save the workload's identity token to a file, which the profile names. None of this works until a service account, a federation issuer, and a federation rule have been set up, so create those three first. Check the job for an exported `ANTHROPIC_API_KEY` or `ANTHROPIC_AUTH_TOKEN` as well, and remove it: unless the provider block sets `profile`, either variable silently wins over your profile.